One way to show Claude that a weather tool's temperature unit can be skipped is to supply sample calls with and without it. For a `get_weather` tool where `location` is required and `unit` (`celsius` or `fahrenheit`) is optional, two samples name a unit and one gives only New York:

```json
"input_examples": [
  {"location": "San Francisco, CA", "unit": "fahrenheit"},
  {"location": "Tokyo, Japan", "unit": "celsius"},
  {"location": "New York, NY"}
]
```

All three must conform to the tool's `input_schema`. In the Claude Messages API, this array is the `input_examples` key, written inside the tool definition beside `name`, `description` and `input_schema`.